Fully linked market sizing models took one management consulting firm hours instead of days when it used Crunched, according to Anthropic's case study. Such models come with granular assumptions, verifiable rationales and clickable links. The Claude-based Excel analyst creates valuation models, business cases and analyses from scratch, and it also works with existing files by filling templates and linking into input sheets. One example is connecting the "management scenario" from a counterpart's model to a private equity associate's own LBO (leveraged buyout) model.